To save a line, the developer of a greenhouse-monitoring product chains two commands with a vertical bar: one builds the agent's settings from sensor layouts, and the next sends them to the Claude API. No error ever appears, so the shortcut looks sound.

Silence proves nothing here. When a request body is piped into the `ant` CLI and arrives too late, `ant` can send the request without it and gives no warning. The safe pattern has two steps: write the other command's output to a file, then redirect that file to stdin. For the beta agents resource:

```bash
./build-greenhouse-settings > body.json
ant beta:agents create < body.json
```

The file can hold JSON or YAML. `ant` also expands `@` file references found in it, so redirect only a document whose origin you trust as much as your own command line.